# Symptom Guide: Which Check to Run in a React Native Zoom Meeting App

This guide matches three situations in a React Native app built on the Zoom Meeting SDK to the checks recommended by the troubleshooting file in the Zoom plugin, a Claude plugin in Anthropic's knowledge-work-plugins repository.

**If `joinMeeting` fails as soon as it is called,** work through three questions:

1. Are the meeting number's format and the password valid?
2. Did SDK initialization succeed before the join was attempted?
3. Is the JWT (JSON Web Token) inside its validity window?

**If the problem involves a component that calls `useZoom()`,** look at where that component sits in the React tree. Any component calling the `useZoom()` hook has to be wrapped in `ZoomSDKProvider`. The plugin's guide files this check under "Provider/hook misuse". A component rendered outside the provider breaks the rule and needs to be brought inside it.

**If the app crashes on Android and it changes language settings,** inspect the values going into `updateMeetingSetting`. The plugin's guide identifies a crash risk on Android from language values and advises against sending that call any language value that is partial or invalid.

Each branch points to a different part of the app. The join branch concerns meeting details, initialization order and a token; the hook branch concerns component structure; the Android branch concerns the language values handed to one settings call.